An engineering manager's gateway uses one shared API key that can reach many Claude models, but her teams are meant to use only a few. She would like approved models to appear in Claude Code's `/model` picker automatically, and she is considering a second, trimmed model-list endpoint to hide the rest.

The `availableModels` managed setting already covers this. Claude Code's gateway model discovery, which reads `/v1/models` from an Anthropic Messages gateway at startup, adds to the picker only those models that `availableModels` allows. A model the gateway returns but the setting excludes gets no row from discovery.

Her administrator allows the approved models in `availableModels` and turns discovery on with `CLAUDE_CODE_ENABLE_GATEWAY_MODEL_DISCOVERY=1`, which managed settings can also deliver. Discovery is off by default so that shared-key gateways don't show every user each model the key can access.